**Our Claude app drafts Word memos. PDFs open right inside the eval report, so I figured docx would too. Is my attachment malformed?**

Probably not. The full viewer for `/claude-api hillclimb` reports doesn't preview Office documents. A docx or pptx is attached with kind `file`, and it shows up as a download chip, the same treatment given to any kind the viewer doesn't render.

```json
{"role":"assistant","content":"...","attachments":[{"kind":"file","ref":"v2/out/case_3.docx"}]}
```

A reviewer downloads the memo from the chip to read it. In-place display covers only `image`, `svg`, `html`, `pdf`, `json` and `text`, which is why your PDFs open in the browser's native viewer while the memos don't.